A client cannot watch the grader reason in Claude Managed Agents, a beta feature, because that internal reasoning is opaque. What the client can see during an outcome's evaluation is evidence that the grader, which checks the deliverable against the rubric, is at work. That evidence is a heartbeat on the session event stream, enough to drive a "grading in progress" indicator and nothing more detailed. The heartbeat's event type is `span.outcome_evaluation_ongoing`.